**Q: I want Claude to start from my report outline but reshape it when the findings call for it. What wording in an Agent Skill allows that?**

Use the flexible form of the template pattern, meant for cases where adaptation is useful. Call the outline a default, invite judgment, loosen the placeholders, and close with permission to adjust:

````markdown
## Report structure

Here is a sensible default format, but use your best judgment based on the analysis:

```markdown
# [Analysis Title]

## Executive summary
[Overview]

## Key findings
[Adapt sections based on what you discover]

## Recommendations
[Tailor to the specific context]
```

Adjust sections as needed for the specific analysis type.
````

The placeholders describe intent without fixing a length or a count of items. For strict requirements such as API responses or data formats, an exact template is the right choice instead.